The Skill 9 Meta-Framework, part of the scientific-problem-selection skill in Anthropic's bio-research plugin, gives a researcher four steps for the first week. The researcher blocks time in the calendar, 1-2 hours to start, and gathers context, meaning background, goals and constraints. Next comes beginning Skill 1 (Intuition Pumps), the ideation stage of the workflow. The last step is to tell Claude the starting point, which could be a vague area of interest or a specific problem already in mind.